A backend developer on call for an online ticketing site hears that checkout failed for some customers overnight. His company's logs, alerts and dashboards are in Sumo Logic, and he would like to look into the failure from Claude Code.

The Sumo Logic plugin for Claude Code covers this kind of work. According to its marketplace listing, it does five things using the Sumo Logic MCP server, which is the server the plugin relies on for these tasks: investigate logs, analyze incidents, check alerts, review security insights and manage dashboards.

Several of these match his morning directly. Checking alerts and investigating logs apply to finding out what happened overnight, and analyzing incidents applies to the failure itself. Reviewing security insights and managing dashboards are available through the same plugin. He can find it at claude.com/marketplace/plugins/sumologic-mcp.